**Q: The EFS CloudFormation template in Anthropic's documentation has deploy instructions right in its header, so I figured it's fine to deploy, or at least to lift the trust policy from. Correct?**

Neither is okay. The published copies of the Amazon S3 CloudFormation template and Terraform file for Enterprise Frontier Safeguards (EFS) contain `o-xxxxxxxxxx` where Anthropic's AWS organization ID belongs. A setup built from them fails **Test setup**.

Both headers do explain how to deploy, but you should not deploy these copies or take a trust policy from them. For a customer-held bucket, the customer runs the file from the Create in AWS step of the Claude Console's **Connect storage** dialog box.